**What does a successful OAuth sign-in through a Claude Enterprise MCP tunnel look like?**

*I'm new to all this. I clicked through our company login for an MCP server that Claude reaches over a tunnel, but how do I know it really worked?*

Look at the connector's status in claude.ai. The connector is the entry through which Claude reaches your MCP server. Once you have connected it from your own connector settings, signed in and approved access, it shows as connected, and that status means OAuth sign-in through the tunnel is working. Make sure that you did both parts, the sign-in and the approval, before you read the status. Any other result means it's time to look up your symptom in the MCP tunnel sign-in troubleshooting entries.